A finance analyst sees that one model costs far less per call and asks whether it is the cheaper choice. The eval-audit-and-sweep skill's sweep guide, from the "Picking the Right Model" workshop, looks at cost per success instead. For each cell, a model-and-setting combination, it aggregates:

- `pass_rate = passes / n_examples`
- `cost_per_task`: mean of `(input_tokens * price_in + output_tokens * price_out) / 1e6` at current per-model $/MTok prices
- `cost_per_success = total_cost / passes`
- `seconds_per_success = total_agent_generation_seconds / passes`
- `p50_latency`: median `agent_generation_seconds` (the agent's summed generation time) per task

Both per-success figures are infinite at zero passes. The guide calls `cost_per_success` and `seconds_per_success` usually the two numbers that matter most, because they fold quality and efficiency into one figure.